The Task 5 (Report Assembly) reference of the initiating-coverage skill, in Anthropic's anthropics/financial-services repository, names "taking shortcuts due to length" as the most common mistake when assembling an equity research report. It says many reports fail because they use placeholders such as "details would be included here" or "see model for data" instead of writing or extracting the content. Its instruction to Claude is the opposite: write every section in full, extract every table, embed every chart, and use whatever tokens are needed.